**Q: `${TUNNEL_ID}` is still sitting unexpanded in my tunnel client config after I ran the heredoc. Did my shell miss something? (Claude Enterprise MCP tunnel, Docker Compose)**

Nothing went wrong. The text `${TUNNEL_ID}` is supposed to stay in `config/tunnel-client.yaml` exactly as written, and you shouldn't swap in your actual tunnel ID. The `relay` block should read:

```yaml
relay:
  tunnel_id: ${TUNNEL_ID}
  token_file: /etc/tunnel-client/connect-token
```

The real ID (it starts with `tnl_01`) goes in the deployment's `.env` file, and the Compose file passes it to the `tunnel-client` service as the `TUNNEL_ID` environment variable. The `token_file` value is the path inside the container, where Compose mounts the connect token that you store on the host at `data/connect-token`.